**The directions-only report**

A directions-only report is what a measured latency search on a Claude API workload delivers when its budget can't reach a final re-run, the fresh pass that would supply the reported numbers. It gives directions with rough sizes. The report marks which directions are solid and which are hints, and it states what settling each one would cost. The user is told of this limitation at the start of the search.